Losing access to the standalone Claude Science app doesn't cancel work already running on a lab cluster or server. A job in progress carries on until it completes or its time limit is reached. What doesn't happen is an automatic move of the results into Claude, where Claude Science now lives; you fetch those files from the machine yourself. This behavior applies to jobs that Claude sent to the cluster or server over SSH.